**"Meeting not found." (Zoom code 300, HTTP 404)**

This Zoom REST API error arrives with the following body:

```json
{
  "code": 300,
  "message": "Meeting not found."
}
```

The REST API common-errors reference in the partner-built Zoom plugin for Claude lists four causes. The meeting may have been deleted. It may have expired, which happens 30 days after last use. The meetingId in the request may be invalid. Finally, the meeting's UUID may have been encoded wrongly in the URL.